# Questions and Answers: Memory Stores, Agents and Beta Headers

These answers follow the documentation for `anthropic_beta_memory_store`, a data source in the Anthropic Terraform provider, which is in public beta.

**What is a memory store?**
A `memory_store` holds agent memories. It is a named container, and its scope is a workspace.

**How does an agent get access to one?**
The store is attached to a session via `resources[]`. That mounts it as a directory which the agent can read and write.

**How does the agent learn what the store contains?**
The store's `description` is placed in the agent's system prompt when the store is attached. For that reason the documentation recommends writing it with the agent in mind, so that the wording is useful to the agent. It is free text with a ceiling of 1,024 characters.

**What comes back if nobody wrote a description?**
The attribute is an empty string when unset.

**Must the memory beta value be listed in the configuration?**
No. The data source always sends `agent-memory-2026-07-22` in the `anthropic-beta` header, whether or not the configuration sets `betas`.

**What is the `betas` argument for, then?**
It is an optional list of strings for sending further values in the same header. Up to three sets of values can end up in `anthropic-beta`: the always-sent `agent-memory-2026-07-22`, the `betas` configured on the provider, and the `betas` given to this data source. The data source's list is sent in addition to the other two and doesn't replace them.